**Q: I'm new to Claude and keep seeing the word "discernment" in Claude Academy material. What does it mean, and why does it matter once I can write a decent prompt?**

Discernment concerns the accuracy and relevance of an AI's outputs. Anthropic's Education Report "How people check Claude's work" calls it one of the most critical aspects of AI fluency.

Beginners usually start with the tool itself: how to describe what they need to Claude, and how to safely give it files and data. As Claude is used for bigger and more complex tasks, a harder question surfaces: how do I know if Claude is right? Discernment addresses that question. The report also notes that discernment is harder to study directly, because it can happen outside the AI tool.